**Q: What states can an MCP task be in? I'm writing a switch statement and don't want to miss a case.**

There are five. SEP-2663, the Model Context Protocol (MCP) Tasks Extension proposal (created 2026-04-27, status Final), defines a task as a durable state machine for a request that runs asynchronously, and types its `status` field like this in TypeScript:

```typescript
status: "working" | "input_required" | "completed" | "cancelled" | "failed";
```

`working` means the request is being processed right now. `cancelled` means the request was cancelled before it completed. Of the other three, `input_required` waits on the client, `completed` carries a result, and `failed` reports a JSON-RPC error. SEP-2663 records the design as accepted, so later protocol changes appear only in the current MCP specification and its changelog.